# Glossary: budgets and cursors in the Claude Tag API

The Claude Tag API, a beta for Claude Enterprise organizations only, manages Claude Tag in Slack. These terms come up when a client sends many requests.

**Budget.** An allowance of requests that permits an initial burst and then refills at a steady rate. Every organization has two, one for reads and one for changes. A request beyond the allowance receives `429 Too Many Requests`.

**Read budget.** The allowance that every `GET` request draws on. Its burst is 120 requests, and it refills at 2 per second.

**Change budget.** The allowance that every `POST` and `DELETE` request draws on. Its burst is 60 requests, and it refills at 1 per second, half the read figures.

**Shared budget.** Budgets are counted per organization, so all of an organization's keys spend from the same read budget and the same change budget. Creating another key adds no capacity. The organization's other Admin API limits are counted separately from both.

**Cursor.** The `next_page` value in the JSON of a list response, present while more pages remain. A client passes it back unchanged as `page` (`Page` in C# and Go) to get the following page. Cursors must not be parsed, edited or built by the client.

**Short page.** A page with fewer items than the requested page size. A page of channels can be short, or even empty, and still carry a cursor, so its length says nothing about whether the list is finished.

**End of list.** A response without a cursor, written `"next_page": null` in JSON. This is the only signal to stop requesting pages.